**Building a capacity dashboard here. Do the org and workspace rate-limit endpoints in the Admin API paginate, or can I read one response and be done?**

Both paginate. The organization list (`rate_limits`, at `GET /v1/organizations/rate_limits`) and the workspace list (`workspaces.rate_limits`, at `GET /v1/organizations/workspaces/{id}/rate_limits`) support pagination, so treat them like the member or workspace lists and do not assume that a single response contains everything. In the Python SDK, iterating the result fetches more pages:

```python
for entry in client.beta.organization.rate_limits.list():
    print(entry)

for entry in client.beta.organization.workspaces.rate_limits.list("wrkspc_..."):
    print(entry)
```

In another SDK, use that language's auto-paging helper, and over raw HTTP follow the cursor pagination. The Admin API is in Anthropic SDK releases from August 26, 2026 on.